**Q: Build command for the claude-cookbooks research agent image? And from which folder?**

Run it from `claude_agent_sdk/` in Anthropic's claude-cookbooks repository, not from the `hosting` folder beneath it:

```bash
cd claude_agent_sdk/
docker build -f hosting/Dockerfile -t research-agent .
```

The `-f hosting/Dockerfile` flag points to the Dockerfile inside the hosting directory, `-t research-agent` tags the image as `research-agent`, and the final `.` makes the current directory, `claude_agent_sdk/`, the build context. The result is the Claude Agent SDK research agent's container image. In the Tier 1 Local Docker instructions, this build is the first step of ephemeral mode, which then runs the image under the name `research-agent`.